Timing decides how a streaming Claude API request reports failure. If the failure happens before the stream starts, the request behaves like a non-streaming one, and existing branches for error codes, HTTP statuses and connection failures apply unchanged. A 429 returned at that point, for instance, can be caught by status, which in the latest Python SDK means `anthropic.RateLimitError`. Errors that the API sends after the stream has started are different: they arrive as error events.